**`agent_type`: when it appears and which value wins**

`agent_type` is the agent name in the JSON input of a Claude Code hook, a handler that runs automatically at a lifecycle event. It is present in two situations: the session uses `--agent`, or the hook fires inside a subagent. When both apply, the subagent's type takes precedence over the session's `--agent` value. A hook firing inside the `Explore` subagent therefore sees the following, whichever agent the session chose with `--agent`.

```json
{ "agent_type": "Explore" }
```